**Three arrangements compared: full handoff, subagent as tool, single loop**

Anthropic's article "Building agents: When to fold subagents into your main agent loop" (Diane Sarkis, October 22, 2026) discusses three ways a main agent can relate to specialist work. A subagent here is an agent with its own context window, tools and instructions.

| Arrangement | What happens | Anthropic's position |
|---|---|---|
| Full handoff | The subagent takes over the conversation | Recommended only when the subagent needs to talk to the user directly |
| Subagent called as a tool | The main agent keeps holding the conversation | Can be effective for a subagent that is kept, and a good first migration step |
| Single agent loop | One model and one context window run an open-ended tool loop | The design Anthropic suggests working toward |

Calling subagents as tools lets a team define a shared response schema, have the main agent verify a conclusion against real data, and trim the input to any final synthesis step. The subagents do not have to be rewritten, and the arrangement supplies a task-completion eval baseline before any decision to fold them in.

Anthropic lists failure modes that survive this step. Each specialist keeps its own prompt, context, owner team and evals. Each call still returns a lossy summary, and every call is a nested model loop that adds latency.

In the single loop, results come back raw. The model emits a batch of tool calls each turn, and the harness (the code around the model) runs them in parallel and returns the output to that same model. The model then issues another batch, asks the user a question, or answers. Turn and cost budgets and write gates are set in the harness. The loop stops at an answer or a budget, with an optional goal or verifier check after the answer.